A four-lesson sequence that opens with "Introduction: From learner to trainer" and closes with "Learner workbook" belongs to a course on Claude Academy (academy.claude.com). Between those two sit the second lesson, "How to use the kit", and the third, "Deck and facilitator guide". The course that arranges its lessons this way is called "AI Fluency for pK-12 Train the Trainer".